**Inference hooks: effect on server and MCP tools after a mismatch**

Inference hooks, when they govern a Claude API request, add one possible consequence to a strict tool call that doesn't match. A call fails to match if its input breaks the schema of a `strict: true` tool or if it names a client tool missing from the request. The response can then stop with `schema_enforcement_failed` rather than go on to run server tools or MCP tools. A response with that stop reason should be discarded, and its calls should not be executed.